An External Key ID sent to the Claude API's beta Update Google-Managed Project Data Controls endpoint can be refused with HTTP status 400 in these two situations. If the key lives in a key management service that the endpoint does not accept, the message identifies the field and the accepted service, and the code is `external_key_provider_mismatch`. If the organization has no active External Key with that ID, the message identifies the field, and the code is `external_key_not_found`.